**The `Anthropic` client class in the TypeScript SDK**

`Anthropic` is the client class of the Anthropic SDK for TypeScript, and an instance of it is the object through which an application sends requests to the Claude API. The class is the default export of the `@anthropic-ai/sdk` package, so the import statement has no curly braces. An instance is created with `new` and an options object:

```js
import Anthropic from '@anthropic-ai/sdk';

const client = new Anthropic({
  apiKey: process.env['ANTHROPIC_API_KEY'],
});
```